**Troubleshooting: questions after Standard and Premium seats become Claude Enterprise seats**

These entries apply to Claude Enterprise organizations that Anthropic has migrated from Standard and Premium seats to the single usage-based Claude Enterprise seat.

**The billing line items no longer say Standard or Premium.**
This is expected. After the migration, billing line items show the new seat type name, "Claude Enterprise". To check the quantity, go to Organization settings → Billing and compare the number of Claude Enterprise seats with what you expected.

**Someone asks whether the Compliance API keys must be regenerated.**
They do not need to be. All existing Compliance API keys keep working once seats have converted, and the organization's Compliance API access continues.

**A developer worries that the Compliance API depends on the old seat names.**
Seat types are not referenced by the Compliance API. The switch from Standard and Premium to Claude Enterprise leaves access and keys as they were.

**Users have lost access to Claude after the migration.**
Look at the org-level spend limit first, under Organization settings → Usage. A limit that used to cover only usage credits now applies to all consumption, and a $0 limit persists and can block everyone immediately. Individual limits also carry over and count all of a user's usage, so a user with a $0 limit is blocked right after migration. Group spend limits stay in place and apply to all usage too.

**Users could not reach Claude on migration day.**
A disruption at the time of transition is part of the process, lasting while Anthropic moves the organization to the new consumption model.